For `--apps buddy` to resolve to the sibling `buddy/device/` payload when provisioning an M5Stack device, each `scripts/*.py` command must be started in the `onboard/` directory of a local clone of github.com/moremas/build-with-claude. That clone, made by the `/maker-setup` slash command, is where the runnable scripts and the `buddy/` app bundle are actually stored. The instructions that call those scripts are the m5-onboard skill, which the cwc-makers plugin includes for reference.